The `memory_store` input of a Claude Managed Agents dream refers to a store that exists before the dream is created. Dreams, in research preview on the Claude API, are jobs that read a memory store plus past session transcripts and produce a new store. When there are transcripts but no store yet, create an empty memory store first, then supply it as the `memory_store` input, for example `{"type": "memory_store", "memory_store_id": store_id}` in Python.